**Turning a Markdown helper into JSON**

Yusuf has a debugging helper for Claude Code saved as a Markdown file. He wants to try a variant for one session without creating another file, but can't see where the helper's name and instructions would go.

The `--agents` flag defines subagents, specialized assistants, as JSON at launch. Every top-level key is an agent's name, and the value under it is that agent's definition. The `prompt` field holds the system prompt, the counterpart of the markdown body in a file-based subagent:

```bash
claude --agents '{
  "debugger": {
    "description": "Debugging specialist for errors and test failures.",
    "prompt": "You are an expert debugger. Analyze errors, identify root causes, and provide fixes."
  }
}'
```

Here the key `debugger` names the agent, and Yusuf's body text moves into `prompt`. He should not begin a name with `-`.